**Phrases that give away a ghostwritten email**

Certain stock phrases tell a customer that the owner did not write the message: "I hope this email finds you well," "Just circling back," "Just following up," "Touching base," "Per my last email," "I wanted to reach out," "Please don't hesitate to reach out," "At your earliest convenience" and "As per our discussion." Claude is instructed to keep all of them out of reply drafts. An owner's own never-dos, when recorded in their voice profile, outrank this default set. The banned lines are listed in the inbox-manager skill of Anthropic's Small Business plugin.